# Questions and answers on how Brand Voice discovery connects to the rest of the plugin

Brand Voice is a plugin for Claude Cowork from Tribe AI. Its discover-brand skill finds a company's brand materials on connected platforms and summarizes them in a discovery report.

**Do users have to collect style guides and decks by hand before generating guidelines?**
Not when discovery has produced a report. The skill tells Claude to hand that report directly to the guideline-generation skill as structured input, which takes the place of manual source gathering.

**How does the report get from the agent to Claude?**
The searching is delegated to the discover-brand agent, and that agent returns the discovery report via the Task tool.

**Do the new guidelines have to be pointed out to enforcement?**
According to the skill, brand voice enforcement uses guidelines automatically once they have been generated from discovery. Enforcement is the part of the plugin that validates AI-generated content against the brand guidelines.

**What happens if discovery is requested with no platforms connected?**
When zero platforms are connected, the skill directs Claude to tell the user two things: which platforms the plugin supports, and how to connect them. The platforms that the skill searches are Notion, Confluence, Google Drive, Box, Microsoft 365, Figma, Gong, Granola and Slack.